Two Claude Code releases stopped old credentials from being used on machines set up for a Claude apps gateway. In 2.1.261, a machine with `forceLoginMethod: "gateway"` pinned in managed settings began disregarding any API key or claude.ai login left behind and asking for `/login`; sessions on Bedrock, Vertex AI and Foundry were not affected. In 2.1.265, a second managed setting got similar treatment, with sessions being gateway sessions from startup and leftover claude.ai logins or API keys going unused. That setting is `forceLoginGatewayUrl`.